**Q: Most of my input comes out of the prompt cache. I've always assumed cached reads run $1 per million tokens on the Fable models. Still right?**

That figure belongs to the older models. The price of a prompt cache read, meaning input tokens served from the cache, depends on which model you call:

| Model | Cache read, per million tokens |
|---|---|
| Claude Fable 5 | $1 USD |
| Claude Mythos 5 | $1 USD |
| Claude Fable 5.2 | $0.20 USD |
| Claude Mythos 5.2 | $0.20 USD |

Reading 50 million cached tokens therefore costs $50 USD on Claude Fable 5 or Claude Mythos 5, and $10 USD on Claude Fable 5.2 or Claude Mythos 5.2. These numbers cover only those four models, so look up the rate separately for any other model.